**`MERCHANT_REQUIRE_HOST_APPROVAL` in the ACME Tickets portal**

`MERCHANT_REQUIRE_HOST_APPROVAL` controls how a staged change, such as a hold release, gets applied in the merchant portal of the entertainment demo in anthropics/commerce-agents. By default the button on the change's preview card applies it, so a chat message like "Good — apply the release." applies nothing until the change is approved on its card. Setting the variable to `0` lets an approval given in chat apply the change.

```bash
MERCHANT_REQUIRE_HOST_APPROVAL=0
```